**We're choosing between Claude Fable 5.2 and Claude Opus 5.6. Does one of them have safety-classifier refusals on more clouds than the other?**

They have identical coverage. In the Messages API, classifier refusals (successful responses that a safety check ended with `stop_reason` set to `refusal`) are listed for both Claude Fable 5.2 and Claude Opus 5.6 on Amazon Bedrock (bedrock-runtime), Claude Platform on AWS, Claude Models on Google Cloud and Microsoft Foundry (hosted on Anthropic). The gaps match as well: Amazon Bedrock and Microsoft Foundry (hosted on Azure) list neither one. Watch the names closely, since Amazon Bedrock and its bedrock-runtime counterpart give opposite answers here, and so do the two Foundry hostings.